Many parties may see a trial's records: regulatory agencies, Institutional Review Board representatives, the Investigational New Drug or Investigational Device Exemption sponsor, funding institutions, representatives of the NIH Institute or Center, the clinical monitor, representatives of the pharmaceutical company that supplies the tested product, and the investigator with other study staff. Protocol authors should describe who would have access, and may also weigh whether outside monitors or auditors need it. These instructions come from Section 10.1.3, Confidentiality and Privacy, of the FDA protocol template in the clinical-trial-protocol skill in anthropics/healthcare.